A 403 with `"error":"policy_denied"` on all of a worker's calls, from the heartbeat onward, points to an OpenShell sandbox built from an unfilled policy in the claude-quickstarts `openshell/` demo. This happens when someone creates the sandbox manually and skips the step that `on-work.sh` performs automatically: running `sed` over `policy.yaml` ahead of `sandbox create`. The fix is to do that step by hand too, writing the real session and environment IDs over the two placeholders in the file's paths, `SESSION_ID` and `ENVIRONMENT_ID`.